**The README and the Go import seem to disagree**

*Our README says the service uses "Claude Models on Google Cloud", yet the Go SDK client has `vertex` in its name. Is one of them wrong?*

Both can be right. Without "(Anthropic managed)" or "(Google managed)" after it, "Claude Models on Google Cloud" covers two offerings, so the README doesn't say which you have. The code does: an SDK client name containing `Vertex` (lowercase `vertex` in Go) means Claude on Vertex AI, the Google-managed one.

Two more checks can confirm it. On Vertex AI, requests go to a host containing `aiplatform`, such as `aiplatform.googleapis.com`, and access uses Google's own IAM roles for Vertex AI. Adding "(Google managed)" to the README would remove the ambiguity.